Three small habits are hiding in a birdwatching app's backend. It stamps the time of each sighting request into the prompt, it dumps a species dictionary to JSON without a fixed key order, and it swaps in a different map tool for some users. To a human reader the prompts look alike, yet Claude's earlier processing is rarely reused.

Each habit breaks prompt caching in the Claude API, which compares the exact bytes of the rendered prompt up to each `cache_control` breakpoint (the marker that ends a cacheable prefix). A changed timestamp, reordered JSON keys and a different tool in the `tools` list all count as differences, and each invalidates the cache from that position onward.

The tool swap reaches furthest, since `tools` render before `system` and `messages`. The fixes are to drop the timestamp or move it to the very end, serialize keys consistently, and keep the tool list the same.